The gentle-reminder example in the invoice-chase skill of Anthropic's Small Business plugin explains why its email to a reliably paying customer works. One reason it gives is the opening, which assumes the late payment is an oversight instead of accusing the customer. Another is the easy out: the sample message says, "I know things get busy — if it's already on its way, please disregard!" Both points concern a customer with a good payment history.